**Unquoted numbers and booleans in `otlpResourceAttributes`**

Farah, an observability engineer, labels the telemetry that Claude Desktop sends to her company's collector. She generates the configuration with a script, and she had added a step that wrapped every value in quotes, turning a floor number such as 4 into "4" and a pilot flag into "true".

The attributes live in the Claude Desktop managed configuration key `otlpResourceAttributes`. In v20.10192.0, released 2026-12-29, its values could for the first time be numbers, `true`, or `false` without quotes. Farah can therefore write the floor number as `4` and the flag as `true`, and drop the quoting step from her script for devices on that version or later. The change arrived with that release, so she checks which versions her fleet runs before she removes the step.